**Keeping `tools` stable when results can be `running`**

Once the `messages` of a Claude beta Messages API request contain a `tool_result` with a `status` of `running`, or a later result for that same call, one particular tool has to be declared in the request. Adding it only at that moment would alter `tools` partway through the conversation, so Anthropic's reference says to include it from the very first request. That tool is the wait tool, `BetaWaitTool20261101`, which lets the model pause on an unfinished call.